An analyst starting an open-ended research run worries about its first move. If the target chosen at the start is locked in for hours, a poor early choice could waste the whole attempt.

The target is not locked in. In the math-proof plugin's siege skill (`/math-proof:siege`), a judge sub-agent plans each round, and at any later plan step it may set a new goal by writing a new line in the claims ledger:

```
OPEN: [GOAL] …
```

That line is the goal from then on. There are two reasons to write it: to replace the goal, for example when it turns out false, or to raise it once the current goal is proved.

The plan brief adds that this freedom "is no reason to aim low in round 1." On an open-ended task the judge still starts with the most significant result it judges the attempt can establish.